**Does `effort` go inside the `thinking` object?**

*It seems like a thinking option, so I was about to nest it next to `type`. I'm using the Claude API TypeScript SDK.*

No. Effort belongs in `output_config`, a separate object at the top level of the request, alongside `model`, `max_tokens`, `thinking` and `messages`. It takes one of five strings: `low`, `medium`, `high`, `xhigh` or `max`. Here the two objects sit side by side in a call to Claude Opus 5.6:

```typescript
const response = await client.messages.create({
  model: "claude-opus-5-6",
  max_tokens: 16000,
  thinking: { type: "adaptive" },
  output_config: { effort: "xhigh" },
  messages: [{ role: "user", content: "Plan a database migration." }],
});
```

The `thinking` object selects the thinking mode, and `output_config.effort` sets the depth.